**I'm cataloguing the tools our Claude plugins expose. Apart from the invention ones, what does Lightbringer include, and what's the total?**

The Lightbringer plugin for Claude, used for patent and invention management, lists 17 tools in total. Five of them concern patent reviews and comments: `list_reviews`, `get_review`, `respond_to_review`, `add_comment`, and `reply_to_comment`. Four more fall outside both the review group and the invention group: `search`, `fetch`, `check_task_status`, and `whoami`. That makes nine tools that are not named for inventions. The other eight are the invention tools, such as `create_invention` and `submit_invention`, which bring the count to 17.